**ANJU Singapore Property Search: an overview**

ANJU Singapore Property Search is a plugin for Claude, listed in the Claude marketplace, that brings the Singapore property site ANJU (anjuspace.com) into a conversation. With it, a user can search for homes, compare them and check them without leaving the chat. It covers homes for sale and homes for rent, across four kinds of housing: HDB flats, condos, executive condos and landed houses.

The plugin comes from Shark Bunny Studio Pte. Ltd. In the marketplace it is filed under two categories, Travel and Websites, and its developer tier is Verified. That tier has a specific meaning: Verified plugins come from developers whose identity Anthropic has verified.

Two components make up the plugin. The first, called Anju, connects to anjuspace.com. The second, named anju-property-search, searches ANJU for Singapore homes to buy or rent, covering the same four housing types, and helps the user decide between them.

The plugin also shapes how Claude handles a search request. It teaches Claude to set ANJU's search filters from what the user asks for, to fall back on a plain-words search only when the filters can't express the request, and to show the user how ANJU read it.